**Q: Can I cut parts of a video just by telling Claude what was said, without scrubbing through the footage? I'm thinking of the Descript plugin.**

You can. The Descript plugin for Claude lists editing video by transcript as one of its key features. You ask Claude to cut a section according to what was said in it, and you can also ask it to trim an intro or remove a retake. Underlord, Descript's AI editor, applies the change in a Descript project that you can open later.